**Where the answer shows up**

Lin, a product manager, tags Claude twice in a Slack channel. The first message asks a simple question about a release date. The second asks Claude to investigate why signups dropped. She scrolls the main channel looking for responses and finds none there.

She should open the thread under each message. After an @-mention in a channel, Claude Tag responds in one of two ways, and both happen in a thread under the message that tagged it. Claude either answers directly in that thread, or starts a working session there when the request needs investigation, tools, or a longer exchange.

Her release date question suits a direct answer. The signup investigation is the kind of request that calls for a working session, and once one starts, a working indicator with a **Stop** button appears at the bottom of that thread.